The error code `user_profile_billing_not_authorized` belongs to the Claude platform's User Profiles API, which platforms use to register the end customers they serve. A developer who meets that string is looking at the value of an `error_code` field:

```
error_code: "user_profile_billing_not_authorized"
```

The object type that holds this field is named `UserProfileBillingNotAuthorizedErrorDetails`.